`cypress-cloud-cli` is a skill that ships with the Cypress plugin for Claude in the claude.com marketplace. It runs the `cy-cloud` CLI, a command-line tool, to inspect Cypress Cloud. The things it can inspect are organizations, projects, runs, specs, tests, failure screenshots and Test Replay data. The skill is meant for cases where the user mentions Cypress Cloud or `cy-cloud`.